Installation is the only setup step for adding instructions about educational code explanations to every Claude Code session through one of Anthropic's plugins. After that, activation happens by itself each time a session starts, and the README states that "No additional configuration is needed." The plugin that works this way is the Explanatory Output Style plugin, found in the `anthropics/claude-plugins-official` repository on GitHub.